**Troubleshooting External Storage status and attachment in the Claude API**

External Storage is a beta Claude API feature in which an organization registers a bucket from its own cloud account and attaches it to Workspaces. The `status` and `user_profile_id` fields of the `BetaExternalStorage` object explain the symptoms below.

**The status has no `healthy` field.** The storage is in `pending_configuration`, which means that it isn't verified yet. The `healthy` and `last_checked_at` fields belong to the `available`, `active` and `draining` statuses.

**`healthy` is `true`, yet the bucket has stopped working.** The flag reports only whether the bucket passed its latest recorded check, and `last_checked_at` gives that check's time in RFC 3339. The value can remain `true` after a failure, so don't use it for monitoring.

**The storage is verified, but Anthropic isn't using the bucket.** A `status.type` of `available` means that no Workspace has the storage attached. The status `active` means that at least one Workspace has it.

**Storage in `draining` can't be attached again.** Draining storage has no Workspace attached and can ordinarily be reattached. Check `removal_started`, which defaults to false. Once it is true, a delete has begun removing the storage, and that can't be undone. Attachment is no longer possible, and another delete finishes the removal.

**One Workspace accepts the storage and another doesn't.** Look at `user_profile_id`. Storage that was created with a user profile can be attached only to Workspaces with that profile, and the bucket's setup must name the same ID. The binding can't be changed after creation.